The `inline-tools-2026-09-15` beta header enables tool changes by value on the Claude API. With it, a conversation can gain a new tool or change an existing one partway through without invalidating preserved thinking, meaning the earlier `thinking` blocks that the API verifies against the conversation before them. The `tools` array stays exactly as the first request sent it, on every request. Each later change is made by appending one `role: "system"` message. Because nothing already sent moves, the earlier thinking keeps verifying.